**The math-olympiad skill's checks for a stuck case**

The math-olympiad skill, part of the math-olympiad plugin in anthropics/claude-plugins-official, lists three checks for when the hard case of a split proof about a function f will not close. The first asks what that case's hypothesis implies about f at other inputs. The second asks whether a different pair (a,b) can be plugged into the governing equation. The third asks whether one is proving too much, since a cleaner contradiction needs less machinery.